An empty argument list on `anthropic.NewClient` is the default way to initialize the Claude API Go SDK.

```go
client := anthropic.NewClient()
```

With nothing passed in, the client resolves its credentials from the environment. It can use `ANTHROPIC_API_KEY`, or `ANTHROPIC_AUTH_TOKEN`, or a profile created with `ant auth login`. This is the preferred form for local development, and it goes with a firm rule: do not hardcode an API key in the program.